"Introduction to evals" is a Claude Academy course with 4 lessons and 1 quiz, and it takes 1 hour. It teaches how to build a small eval (short for evaluation) on your own data. The purpose of that eval is to let you choose a Claude model and a prompt from evidence.